**Q: My Claude Managed Agents agent ended its turn, but the workflow run it started hasn't finished. Did something break?**

That behavior is normal. The server executes a workflow run (one execution of the program the agent wrote) in the background, so the agent on the session's primary thread doesn't have to sit and wait. During the run it can keep working, check on the run, or end its turn. A session can also have several runs open at the same time. To know where a run stands, have your client follow the session's event stream, where run events arrive. Phase events mark progress through the run's named stages. Workflow runs are a beta feature of Claude Managed Agents, with the beta header `managed-agents-2026-04-01`.